To spot declined items, a developer at a home-network gadget store searches the text of each generated buying guide for phrases like "I can't help". The guides come from a bulk Claude job, and he wants a dependable check in place of phrase matching.

Claude Message Batches mark a decline in the result itself. A request turned down by a safety classifier has result type `succeeded` and stop reason `refusal`. In the Python SDK, he passes the ID of a batch that has ended to `client.messages.batches.results` and filters on both values:

```python
import os
import anthropic

client = anthropic.Anthropic()
batch_id = os.environ["MESSAGE_BATCH_ID"]

refused_ids = []
for entry in client.messages.batches.results(batch_id):
    result = entry.result
    if result.type == "succeeded" and result.message.stop_reason == "refusal":
        refused_ids.append(entry.custom_id)
```

The collected `custom_id` values identify the guides to retry. Results omit the original request, so he finds each prompt in his own records.